"Can view" and "Can edit" are the two permission levels for a shared classic project in Claude on Team and Enterprise plans. "Can view" lets members see project contents, knowledge and instructions and chat within the project, but not edit it. "Can edit" lets members modify instructions and knowledge, update member settings, actively contribute, and, on Enterprise plans, add project tags. Keep sensitive information out of tags, because tag names and values are visible to all users in your organization.